**We're moving an old production prompt to a frontier Claude model. Apart from wordy instructions, what leftovers should I look for?**

Anthropic's article "Reducing cost and improving performance with Claude Platform" names three worth checking. Stale examples are few-shot examples tuned to an older model's failure modes, and they can teach a frontier model to imitate long reasoning chains on requests that don't need them. Contradictory rules, such as "always refund within policy" alongside "never issue refunds without escalation", can be followed more literally because frontier models are better at instruction following, and performance degrades as a result. Dated configuration means settings written for an older Claude generation, such as manual thinking budgets, which Claude Platform can reject after you upgrade to a frontier model.